For a Claude Fable 5.1 lead agent to make progress on other parts of a coding task during delegation, the call that kicks off the delegated work cannot last as long as the work itself. A call that stays open until the helper finishes makes the lead stop and wait every time. The fix lives in the subagent-starting tool: build it to return immediately. The harness then delivers the helper's result in a later `user` message when it is ready.